A computer science student, Arjun, is building an Android video study room for a class project. To avoid running a server, he considers pasting his Zoom credentials into the app and having the phone create its own pass to enter each session.

The Zoom plugin's Android Video SDK skill advises against that shortcut. The skill, part of a partner-built Claude plugin in Anthropic's knowledge-work-plugins repository, says that Video SDK session authentication is token-based and server-generated, and it instructs: "Keep token generation and key/secret handling server-side only."

Arjun therefore needs a backend token endpoint for Video SDK JWT generation. That backend holds the Video SDK Key/Secret and uses it to generate a short-lived token. His Android app gets the token from the endpoint and joins the session by `sessionName` plus token, and the key and secret never go into the app.